# How to create a Zoom app with the Zoom plugin's zoom-general skill

The partner-built Zoom plugin in the GitHub repository anthropics/knowledge-work-plugins is a Claude plugin for planning, building and debugging Zoom integrations. Its cross-product reference skill, `zoom-general`, describes what a developer needs before building and how to get it.

**What you need**

The skill names three prerequisites:

- a Zoom account on the Pro, Business or Enterprise plan
- an app created in the Zoom App Marketplace (marketplace.zoom.us)
- OAuth credentials, meaning a Client ID and Secret

**Creating the app**

The skill's Quick Start covers app creation in five steps:

1. Go to marketplace.zoom.us.
2. Click **Develop** → **Build App**.
3. Select an app type. The skill's `references/app-types.md` file is a decision guide for this choice.
4. Configure OAuth and scopes. `references/scopes.md` is the OAuth scopes reference, and `references/authentication.md` covers OAuth 2.0, S2S (server-to-server) OAuth and JWT patterns.
5. Copy the credentials into your application. `references/environment-variables.md` lists standardized `.env` keys and where to find each value.

These steps correspond to the second and third prerequisites, the Marketplace app and the credentials. The Quick Start has no step for obtaining the Zoom account itself.

**Checking the integration**

For operations, `zoom-general` points to `RUNBOOK.md`, a 5-minute preflight and debugging checklist for Zoom integrations. If the problem is a mismatch between tokens and scopes, the skill's use-case index also links `use-cases/token-and-scope-troubleshooting.md`, which is meant for debugging OAuth scope and token mismatch issues.